**Noise in a Claude API latency measurement**

Noise, in Claude API latency testing, is the gap between two runs of the same unchanged setup. To estimate it, run the current setup twice on the eval (the project's quality test set) and see how far apart the two results land. When a change's measured difference falls inside that gap, the finding is "can't tell". That verdict is different from "no change".